**After a refusal gets retried, do I collect the refusal first and then fetch the real answer?**

*I assumed two models meant two round trips for my code.*

There is no second fetch. With server-side fallback on the Claude API (beta, `server-side-fallback-2026-07-01`, on supported models such as `claude-sonnet-5-6`), you send one request with the `fallbacks` field and you get one response. When a safety classifier refuses, the API moves to another model within that same request, however many attempts run.

That single response isn't always an answer. Under `"default"` routing, the API goes only one level deep, so if the selected model also declines, its refusal is what you receive. A refusal in a category that is excluded from server-side fallback also comes back as the response, with no further models tried. Keep your refusal handling in place for those cases.